To keep a product team's action items from slipping between meetings, Anthropic describes a workflow in which Claude goes through every transcript and collects action items and owners in a single list. The list goes to the team in Slack, and open items get a follow-up ahead of the next meeting on Google Calendar. In the sample prompt, run on "Opus High," the user asks for owners to be reminded two days before the next meeting if their item is still open. The Claude product overview page titles this use case "Keep up with meetings all day."